Confirming that a single Claude reply really came at fast speed takes one line of Python after the Messages API call:

```python
client = anthropic.Anthropic()

response = client.messages.create(
    model="claude-opus-5-5",
    max_tokens=1024,
    speed="fast",
    messages=[{"role": "user", "content": "Hello"}],
)

print(response.usage.speed)  # "fast" or "standard"
```

The printed value comes from the `speed` field of the `usage` object, which also carries `input_tokens` and `output_tokens`. When the question grows from one reply to every team's fast mode consumption and spend, turn to the Usage and Cost Analytics API.